**Fetching a full roster of saved instructions with cURL**

The Compliance API's user preferences endpoint (beta, Claude Enterprise organizations only) returns results in pages. Here is a complete pass over one organization at the largest page size.

The opening request sends the Compliance Access Key in `x-api-key` and sets `anthropic-version` to `2026-10-21`:

```bash
curl --fail-with-body -sS -G \
  "https://api.anthropic.com/v1/compliance/organizations/91012d09-e48b-438e-a489-1bebfd8fa6f9/user_preferences" \
  -H "x-api-key: $ANTHROPIC_COMPLIANCE_ACCESS_KEY" \
  -H "anthropic-version: 2026-10-21" \
  --data-urlencode "include_unset=true" \
  --data-urlencode "limit=100"
```

Omitting `limit` would give the default of 20, and 100 is the ceiling. Items in `data` consist of `conversation_preferences`, `cowork_global_instructions` and a `user` object with the member's `id` and `email_address`.

When the response includes a `next_page` token, copy it without modification into `page`:

```bash
curl --fail-with-body -sS -G \
  "https://api.anthropic.com/v1/compliance/organizations/91012d09-e48b-438e-a489-1bebfd8fa6f9/user_preferences" \
  -H "x-api-key: $ANTHROPIC_COMPLIANCE_ACCESS_KEY" \
  -H "anthropic-version: 2026-10-21" \
  --data-urlencode "include_unset=true" \
  --data-urlencode "limit=100" \
  --data-urlencode "page=$NEXT_PAGE"
```

Notice that `include_unset=true` is repeated. Any `user_ids[]` values would be repeated too, because changing or dropping either parameter between pages returns 400 Bad Request.

To focus afterward on one group's people, list that group's members. A member's `user_id` is the `user_...` identifier that the Activity Feed, chat list and remote session list accept. It equals `user.id` on local sessions and on user-owned remote sessions, whereas agent-owned remote sessions place a human's ID, when recorded, in `started_by_user.id`.